"Contents" has a specific meaning for Claude Tag Bundles. The word covers a Bundle's instructions, its repositories, its plugins, its credentials, and its domain entries. It matters because the Claude Tag API, which is in beta and open to Claude Enterprise organizations only, can't change the contents of every Bundle. For some Bundles, claude.ai is the only place to make the change, so a developer has to ask someone who can change a Bundle there, such as an organization owner or a Claude Tag admin.